`CLAUDE_RUNNER_REPO_REF` holds the revision a session asked for, and a Claude Code self-hosted runner passes it to your `checkout` hook, the lifecycle hook that runs in place of the runner's own clone. It matters when a session fails with `couldn't find remote ref` even though the branch exists: a git command in the hook can print that text to stderr before the hook exits non-zero. Find that command and correct the ref it asks for or the remote it fetches from. Self-hosted environments are in public beta on Team and Enterprise plans.